Stock tied to a date or a clock is modeled twice among the runnable samples. Hold releases that add real capacity and event pacing serve operators whose customers see a venue map, transfers, waitlists, and timed holds, which describes the entertainment example. Date-window rate moves and an occupancy calendar serve operators whose customers see an itinerary component and date-bound inventory, which describes the travel example. Both run on fictional data in Claude for commerce, an open-source blueprint for commerce agents built on Claude.